Two researchers in the same lab pick the same gateway model, `acme-claude-sonnet-4.6`. For one of them, the chosen amount of thinking takes hold. For the other, on a laptop that hasn't been updated in a while, it seems to make no difference.

The dot in the version is the culprit. In Claude Desktop on third-party (3P), versions before Claude Desktop 4.16336.0 treat an ID such as `acme-claude-sonnet-4.6` as Claude Sonnet 4 and send no effort level, the setting for how much thinking Claude puts into a response. From 4.16336.0 on, the dotted ID is treated as Claude Sonnet 4.6.

Until every device runs Claude Desktop 4.16336.0 or later, the lab's administrator should write the model version with hyphens:

```json
{
  "inferenceModels": ["acme-claude-sonnet-4-6"]
}
```

Sessions treat the hyphenated ID as Claude Sonnet 4.6.